# Troubleshooting cached `$.model.complete` calls in a Claude Code mod

These entries apply to a JavaScript mod that sets cache breakpoints, the `cache: true` marks that end the cached start (prefix) of a request, as in `prompt: [{ text: RULES, cache: true }, { text: e.args }]`. `RULES` is the mod's own static string, and `r` is the call's result.

**The error ends with `takes { model, prompt } (host check)`.** Claude Code is older than v2.1.292, the first version that accepts arrays of `{ text }` blocks. Update it. Those older versions treat an array in `system` differently: they leave it out of the request.

**Nothing was thrown, yet `r.text` is absent.** Claude API failures don't reject the call. Check `r.isAnswered`, and when it's `false`, read `r.reason`. A rejection signals a request that Claude Code won't send, such as one for a model your organization blocks.

**`r.reason` reports `api-error` after more breakpoints were added.** Count them. The API accepts up to four per request and returns this error for one more.

**Calls spaced well apart never read the cache.** An entry expires five minutes after it was last used. The call can't change this time to live (TTL), which comes from the user's Claude Code settings. Setting `subagentPromptCacheTtl` to `1h` extends it to an hour.

**A breakpoint in `system` misses on Amazon Bedrock, Claude Platform on AWS, Google Cloud's Agent Platform, Microsoft Foundry, or an LLM gateway.** Claude Code starts the system prompt with an attribution block, fingerprinted from the beginning of the user message. The `api.anthropic.com` endpoint removes it before caching, whereas these endpoints receive it as prompt content, so a `prompt` that starts differently can cause a miss. Move the static content and its breakpoint to the start of `prompt`.